# Pricing one run twice: estimating the caching benefit on Claude Managed Agents

The usual way to value a feature is to compare two settings. Claude Managed Agents applies prompt caching (reuse of a repeated prompt prefix) itself, so Anthropic compared two prices for the same requests instead, using the token counts recorded from Claude Haiku 5.5's run of 79 scripted tasks on October 7, 2026.

## The two totals

The numerator charges every input token at the input price and leaves output tokens as they were. The denominator treats each session by itself, with each request's prior prompt as a cache read and its new tokens as a 5-minute cache write. Every request is priced for its own prompt length in both totals, so the 87 requests above 100,000 tokens pay the higher long context prices twice over and are compared like for like. The ratio is 1.7.

## Why a second number exists

Each task had five attempts running side by side, and those sessions read one another's cache entries. On the counts as recorded, the factor is therefore 1.9. Anthropic's reported costs for the run use those recorded counts.

## What holds the ratio down

A cache entry repays its write through later reads, and these sessions offered few. The median session had 4 requests. Most input came in as tool results on the second or third request and was read back only once or twice. A second run, on October 8, also gave 1.7.

## Limits

The cost figures for Claude Haiku 5.5, and for Claude Haiku 4.5 on the same tasks, rest on one October 7 run per model. They cover tokens at list prices with 5-minute caching, computed per request, and omit session runtime.